**Q: One of the scheduled jobs in our oncall-kit channel is driving me up the wall. Who do I have to ask to turn it off, and how do I even find its name?**

You can stop it yourself. In Anthropic's oncall-kit, the scheduled jobs running in a channel are called routines, and anyone in the channel can disable one. To see what is running, ask:

```
@Claude what routines are set up in this channel?
```

Then stop the one you want, filling in its name:

```
@Claude disable the {{routine name}}
```

The same list of routines is pinned in the channel canvas, Slack's shared doc attached to the channel, under the heading "Standing work in this channel".